A company running SAP, Oracle, Workday and other enterprise systems has code, configuration, master data and transactions spread across all of them. Bringing these into a single view is the job of the living map offered by Tessera AI, a Claude-powered product on the Claude Marketplace, whose listing describes the map as a way for the customer to see its whole estate.